# How to turn on the Files API with S3 on a self-hosted Claude Managed Agents server

A self-hosted Claude Managed Agents server has no file store by default, so its Files API is off. These steps enable it with an S3 bucket. Make the edits in the server's settings file: `compose.config.yaml` for Docker Compose, or the `server.config` value of the Helm chart for Kubernetes.

1. **Confirm the store.** The `s3` file backend needs `store.backend: postgres`, as do `azure` and `gcs`. The fourth option, `directory`, is meant for servers on one host.
2. **Choose the backend.** Set `files.store.backend` (`CMA_FILES__STORE__BACKEND`) to `s3`.
3. **Locate the bucket.** Put its name in `files.store.s3.bucket`. Set `files.store.s3.region` (`CMA_FILES__STORE__S3__REGION`) as well, unless `AWS_REGION` is set, because the region defaults to that variable's value and is otherwise required.
4. **Restart and check.** On Docker Compose, run `docker compose restart cma-server`, then confirm that `docker compose ps cma-server` shows `healthy`.

Other backends replace step 3 with their own keys:

| Backend | Location settings |
| --- | --- |
| `azure` | `files.store.azure.account`, `files.store.azure.container` |
| `gcs` | `files.store.gcs.bucket` |
| `directory` | `files.store.directory.path`, an existing directory |

A server that moved from `memory` to `postgres` for step 1 also obeys different concurrency settings. `limits.max_active_sessions`, which caps the sessions running a turn at once (default `64`, with `0` for no limit), works only on `memory`. On `postgres`, the cap is `scheduler.max_concurrent_turns`: `128` turns per server by default, and never less than `1`. Another setting for `postgres` alone is `scheduler.claim_poll_interval` (`CMA_SCHEDULER__CLAIM_POLL_INTERVAL`), the frequency at which a server with a free turn slot checks the database for waiting work. It defaults to `1s` and can go down to `50ms`.